Before speeding up a farm-management app's crop reports, a developer budgets a week for a second event parser, assuming unbuffered tool input must use its own format.

No second parser is needed. Fine-grained tool streaming, enabled per tool with `eager_input_streaming: true`, delivers fragments through the same Streaming messages events that standard tool use has on the Claude API. The accumulation steps are identical:

1. On `content_block_start` with `type: "tool_use"`, start an empty string.
2. For each `content_block_delta` with `type: "input_json_delta"`, append `event.delta.partial_json`.
3. On `content_block_stop`, parse the string.

What changes is the assumption about the result. The server hasn't validated these fragments, so the joined string might not be valid JSON. The report code should guard the parse, and input that fails to parse can be returned to Claude.